Twenty-one tools make up one Claude marketplace entry, and their names span ten areas: templates, SMS campaigns, A/B test analytics, email campaigns, segments, lists, attributes, contacts, senders and the account itself. Names such as `contacts_get_contacts` and `campaign_analytics_get_ab_test_campaign_result` appear among them. The entry with these 21 tools is Brevo, the plugin that connects a Brevo account to Claude.